# Briefing for Teams Operating a Zoom WebSocket Consumer

**Document.** The "WebSockets 5-Minute Preflight Runbook" lives at `skills/websockets/RUNBOOK.md` in the Zoom plugin, a partner-built Claude plugin in the anthropics/knowledge-work-plugins GitHub repository. Its purpose is to catch common Zoom WebSockets failures quickly, ahead of any deep debugging.

**Status.** By its own description the runbook is a recommended operational convention. It is not a required skill file, and `SKILL.md` remains the standard agent-skill entrypoint.

**What operators take on.** The runbook ties the choice of WebSockets to ownership: pick them when you can own connection lifecycle monitoring and reconnect behavior. Where persistent low-latency delivery is not needed, it notes that webhook delivery may be simpler to operate.

**Minimal reliability policy.** Three rules apply.

- Backoff is exponential with jitter, meaning the wait between reconnect attempts grows and includes random variation.
- Retries are capped, and an alert is raised after sustained failures.
- Each subscription stream has only one active consumer in each environment.

**Checking the service.** A GET request confirms that the access token works against the Zoom API, and `pm2 logs` shows the service's application logs while reconnect tests are forced:

```bash
curl -X GET "https://api.zoom.us/v2/users/me" \
  -H "Authorization: Bearer $ZOOM_ACCESS_TOKEN"

pm2 logs your-websocket-service --lines 120
```

**Expected outcome.** The API probe should return JSON, as should the runbook's token probe. The logs should show connect -> receive -> reconnect in that sequence.